**Will my backend need a new API key once I host the sandbox?**

No replacement is required. When the tool execution of a Claude Managed Agents (beta) agent moves from Anthropic's containers to your own hosts, your backend keeps authenticating as before, whether it uses an API key, AWS credentials, or Google Cloud credentials. You also keep the MCP servers and the skills you already set up. All of these are on the list of things that carry over from a cloud environment to a self-hosted sandbox.